**The least you must set for `ant` to use your Google Cloud project**

One of three settings is the minimum for switching the `ant` CLI to Claude Models on Google Cloud (Anthropic managed): project, workspace ID or location. A base URL given with `--google-cloud-base-url` doesn't count toward that minimum, `GOOGLE_CLOUD_PROJECT` doesn't either, and having both changes nothing. The flags that do qualify are `--google-cloud-location`, `--google-cloud-workspace-id` and `--google-cloud-project`.